Header fixes for the `anthropic` Python SDK 1.x come in two kinds, and other header code usually needs no change. A name written in two casings so that both lines would be sent becomes one comma-joined value. A `bytes` value, which now raises, gets `.decode()`.

```python
# Before
client.with_options(default_headers={"X-Tag": "a", "x-tag": "b", "X-Id": raw_id})

# After
client.with_options(default_headers={"X-Tag": "a,b", "X-Id": raw_id.decode()})
```